A mobile developer named Tunde keeps one Claude Code session on his MacBook for the app and another on a Linux workstation for the backend. Whenever an endpoint changes, he copies notes from one terminal to the other by hand, and he would like the two sessions to pass word along directly.

Version 2.1.224 of Claude Code made that possible with cross-session `SendMessage`. Claude Code sessions can message each other on any of the user's machines, so a session on the laptop and one on the workstation are both within reach. A companion tool, `ListAgents`, discovers the sessions: `ListAgents` finds them, and `SendMessage` carries the message.

The feature was added for macOS and Linux. Tunde's two machines both qualify, since one runs each of those systems.